Which React version a project needs for Zoom's prebuilt web video interface depends on the toolkit version that is installed. React 18 is commonly required, according to the `ui-toolkit/web` skill in the partner-built Zoom plugin for Claude, but the installed package's peer dependencies are the place to check. The skill adds the library, the Zoom Video SDK UI Toolkit, to a project with two commands:

```bash
npm install @zoom/videosdk-zoom-ui-toolkit jsrsasign
npm install -D @types/jsrsasign
```